A container `ProxyCommand` for a Claude Desktop SSH session has three prerequisites. The container must have the OpenSSH server. It also needs a host key that persists when the image is rebuilt. Finally, `ssh` has to log in as the container user, such as `dev` in an entry with `User dev`, without prompting you for anything.